Todd Lohr, KPMG US Vice Chair and Head of Client Technology & Innovation, advised leaders weighing frontier models to "adopt and secure at the same time." In a November 2026 interview he told them to think through safety and security, define guardrails, and put them in place so they can move faster through the enterprise, with deployment aligned to business strategy and done safely and securely. Lohr said "wait and see" is not likely a sustainable answer for most organizations, since he could think of no business or industry that would avoid some level of AI disruption.